Marisol, a backend engineer, has an outline ready for a technical spec and plans to write the summary first because it sits at the top of the page. She is unsure whether that is a sensible order.

The doc-coauthoring skill, a workflow for writing documents with Claude from Anthropic's anthropics/skills GitHub repository, points elsewhere. When a document's structure is clear, it tells Claude to ask the user where to begin and to suggest whichever section has the most unknowns. For decision docs, that is usually the core proposal. For specs, it is typically the technical approach. The skill also says summary sections are best left for last.

Under these instructions, Claude would ask Marisol which part she'd like to start with and would suggest the technical approach, provided it holds the most unknowns. Her summary would wait until the end.